A freelance developer is drafting standing instructions for a bicycle-repair help bot and would like a real, full-length example to study. He has been coaxing the Claude app to describe its own instructions and pasting the fragments into a notes file, with no way to tell how accurate they are.

He can read the actual text instead. The system prompt that Claude Opus 5.6 (`claude-opus-5-6`) uses on claude.ai and the Claude apps is published in the Claude Platform release notes, under system prompts, at https://platform.claude.com/docs/en/release-notes/system-prompts/claude-opus-5-6.

The scope of that page matters: it shows the prompt for Claude Opus 5.6 specifically, as used on claude.ai and in the Claude apps. For advice on getting the best results from the model in his own bot, the Claude Opus 5.6 prompting guide is at https://platform.claude.com/docs/en/build-with-claude/prompt-engineering/prompting-claude-opus-5-6.